MCP servers configured under the name `anthropic-skills` or `claude-ai` listed no skills or prompts in Claude Code 2.1.282, although their tools kept working. Renaming the server in the MCP configuration made the skills and prompts appear again. Claude Code 2.1.283 reverted the behavior for the `claude-ai` name, so an MCP server called `claude-ai` has its skills and prompts load again.